Checking a storefront on her phone, a designer who also writes front-end code sees that something is off on the sign-in page and wants Claude Code to correct it. Anthropic's agentic coding guide advises using visual debugging strategically: for UI issues, take screenshots and describe exactly what is wrong. It contrasts "the button looks weird" with "the login button extends 20px beyond the container border on mobile screens." The second version names the element, the measurement and the screen type. For command-line tools, the guide's equivalent is to share the terminal outputs from before and after. Both practices address the context gap, the guide's term for vague descriptions that give the AI nothing to work with and lead to wasted iterations.